**Q: I'm a first-time founder building an MVP with AI coding tools, and features are so cheap to add that I keep adding them. How do I set limits?**

Write the limits down before any feature gets built. The MVP stage chapter of Anthropic's guide "The Founder's Playbook: Building an AI-Native Startup" calls scope creep without friction one of the defining failure modes of AI-era MVPs (minimum viable products). It advises using Claude to create a scope document with three parts: what the MVP does, what it deliberately does not do, and feature amendment criteria. That last term means the specific evidence from real users that would justify adding something new. The guide pairs this with documenting the application architecture, which also happens before building starts.